**Minutes: operations group meeting on adopting CMEK for Claude Enterprise**

Topic: effects of customer-managed encryption keys (CMEK) on current workflows.

**1. Client-facing artifacts.** Devi asked whether slide decks could still be published by public link. They can't: under CMEK, artifacts are shareable only within the organization. Content in conversations and the **Artifacts** tab is encrypted with our key across Claude Design, Slides, Docs, Data, Motion, Sheets, Whiteboards and the beta design systems. Older work from the retired standalone Claude Design app (claude.ai/design) might not be.

**2. Beta features.** Rafael proposed treating all betas as lost. The group rejected the shortcut, since Claude Science and design systems are betas under our key, whereas Claude Security and Claude Code contribution metrics from GitHub are betas that turn off regardless of settings. Noted: beta and research preview features might not be covered and can break, and the list of affected features is not exhaustive.

**3. Scheduled tasks.** In the unified Claude experience, where chat and Cowork are combined, our key encrypts each task's name, its instructions and the content of its runs. Cloud runs lose OpenTelemetry export and can't use a member's computer, because that export and Computer access are both off.

**4. Monthly adoption report.** Skill and connector analytics will exclude chat usage, including unified-experience chat, in the claude.ai dashboard and the Claude Enterprise Analytics API alike. Custom connectors go unnamed, and a placeholder replaces custom skill and custom plugin names. Claude smart reports and thumbs up/down ratings end.

**Actions.** Devi finds another route for external decks. Rafael reviews the affected-features list with each team before setup.